Translators at a localization agency find that long conversations hit the provider's size limit before the desktop app summarizes the history to free up room. The agency's developer remembers simplifying the token counts that the proxy sends back, keeping only the fields her billing script reads.

That simplification is the cause. An LLM gateway for Claude Desktop on 3P (third-party) must return the provider's `usage` object unchanged on every response, including `cache_creation_input_tokens` and `cache_read_input_tokens`. The session counts the conversation's tokens from the `usage` of the latest response, and that count affects when it compacts, meaning summarizes, the conversation. With the cache fields missing, the session undercounts, so requests reach the provider's limit before compaction happens. The developer should remove the filtering and pass the provider's `usage` object through exactly as received.